# Questions and answers: deleting projects across organizations with the Claude Compliance API

These answers cover projects in the new projects experience, deleted through Anthropic's Compliance API with `DELETE /v1/compliance/apps/projects/{project_id}`, when several organizations sit under one parent organization.

**Can one key delete such projects in every organization?**
That depends on where and when the key was made. Keys created at admin.claude.com reach any organization under the parent, as do most older keys that work across all organizations. A Compliance Access Key (`sk-ant-api01-...`) created in claude.ai after June 2026 is limited to deleting them in the organization it was created in.

**What happens when a limited key targets another organization's project?**
The call can return a 403 `permission_error` that has no error code and a message starting with `Your API key can delete this kind of`. The key's own organization does not hold the project. Send the delete again with a key that covers only the project's organization.

**Why can a key with wide reach still be refused?**
The project's organization may have compliance settings that demand its own key. The 403 then carries `organization_requires_own_api_key` in `error.details.error_code`, and the project delete's message reads:

```text
The project's organization has compliance settings under which only an API key created in that organization can delete this kind of project. Nothing was deleted.
```

Use a Compliance Access Key covering that organization alone and repeat the request.

**Would adding scopes fix either response?**
No. Neither response is about scopes. The key does need `delete:compliance_user_data`, but lacking it produces a different message, which begins `Missing required scopes.`

**Do file deletes behave the same way?**
`DELETE /v1/compliance/apps/chats/files/{claude_file_id}` on one of the project's files can be refused too. Its wording differs, so rely on the error code when one is present.